A university's agent repairs broken links across the course catalog. After it was moved to `medium` effort to save tokens, it started fixing some pages, listing the remainder, and offering to continue. Effort is the level that sets how much Claude Fable 5.2 thinks and how many tool calls it makes, and the model is more likely to stop early at `low` and `medium`.

For agentic work at those levels, add system prompt text about finishing the whole task. Anthropic's suggested text opens like this:

```text
# Finishing work
Please avoid stopping while you still owe work the user asked for. Be persistent and do not stop unless needed.
```

The full text also says to work through ordinary obstacles such as timeouts, leave deliberate blockers alone and report them, and still confirm risky or destructive actions. Add it in new conversations only, since changing `system` on a resumed one can cause a 400 error.